# Troubleshooting the Ruby MCP chatbot client

These entries cover the Ruby client from the Model Context Protocol (MCP) tutorial "Build an MCP client", an LLM-powered chatbot that connects to MCP servers and talks to Claude.

**You are unsure whether your machine qualifies.** macOS, Windows and Linux are all supported. Confirm that Ruby is at version 3.2.0 or higher, because the Anthropic Ruby SDK requires it, and that you have an Anthropic API key.

**The API key is not in place.** The client's key belongs in a `.env` file under the name `ANTHROPIC_API_KEY`. Keys come from the Claude Console. Recreate the file with your real key, and keep the key secure by making Git ignore the file:

```bash
echo "ANTHROPIC_API_KEY=your-api-key-goes-here" > .env
echo ".env" >> .gitignore
```

**You see "Server script must be a .rb, .py, or .js file."** This `ArgumentError` is raised when the client maps the server script's extension, read with `File.extname`, to a launch command and finds no match. Pass a script of a supported type:

| Extension | Command |
|---|---|
| `.rb` | `ruby` |
| `.py` | `python3` |
| `.js` | `node` |

Python servers are started with `python3`, not `python`.

**You lowered the token limit and replies have too little room.** The client's own settings are:

```ruby
ANTHROPIC_MODEL = "claude-haiku-5-5"
MAX_TOKENS = 10000
MAX_TOOL_TURNS = 10
```

Thinking and the reply both count against `max_tokens`, and `claude-haiku-5-5` thinks adaptively unless told otherwise. Restore `MAX_TOKENS = 10000`, or choose a value that leaves space for both parts.